To cover every linked organization under a Claude Enterprise parent organization with Compliance API access from one new key, the place of creation is decisive. The Enterprise Admin API key has to be created at admin.claude.com. Without that step, Compliance API scopes on a new key, for example `read:compliance_org_data`, don't extend to all of the linked organizations.